After every pause, a genealogy app's home-made research agent forgets where it was, so its developer serializes the chat history and zips the working folder by hand. He would like that state kept for him, and he wants to know what comes with such a design.

Claude Managed Agents (beta) is stateful by design. A session, meaning a running agent instance, is long-running and resumes cleanly after pauses. Conversation history, sandbox state, and outputs are stored server-side, which replaces his zip files. That storage has a consequence: Managed Agents is not currently eligible for Zero Data Retention or for HIPAA Business Associate Agreement (BAA) coverage. Zero Data Retention has one exception, self-hosted Claude Managed Agents, where you store that data yourself. Sessions can be deleted at any time through the API, and uploaded files can be deleted separately.